**Why does `batches.results` fail in the Claude API Ruby SDK?**

*I'm porting a batch script to Ruby and wrote `client.messages.batches.results(batch.id)`. It doesn't work. Is my batch broken?*

That call can't tell you anything about the batch, because the method doesn't exist: the Claude API Ruby SDK has no `batches.results`. To read the output of a Message Batch (a set of message requests submitted together and processed in the background), call `results_streaming` with the batch ID and iterate over it:

```ruby
client.messages.batches.results_streaming(batch.id).each do |entry|
  puts "[#{entry.custom_id}] #{entry.result.type}"
end
```

Each `entry` carries the `custom_id` you gave the request and a `result`. Run this once the batch's `processing_status` is `:ended`.